**Q: Opus 5.5 "system prompt" vs. "system card": one doc under two names?**

No. These are two separate Claude Opus 5.5 documents, with different contents and different hosts.

- The **system prompt** is the prompt Claude Opus 5.5 uses on claude.ai and the Claude apps. It sits in the release notes on platform.claude.com: https://platform.claude.com/docs/en/release-notes/system-prompts/claude-opus-5-5
- The **system card** holds safety evaluations and deployment decisions for Claude Opus 5.5. It sits on www.anthropic.com: https://www.anthropic.com/claude-opus-5-5-system-card

When someone hands you a link, the domain tells you which of the two it is. A platform.claude.com address under `release-notes/system-prompts` leads to the prompt, while a www.anthropic.com address ending in `-system-card` leads to the card.